The promotion rule in the model × effort cost walk, an eval-driven search over Claude model tiers and effort levels, requires n >= 2 near the floor. It applies to any cell about to become the incumbent, the passing cell whose cost c* limits what gets probed next. If that cell's margin over the quality floor is inside the noise bar, established from repeated baseline runs, the cell gets a second run before c* moves.